An authentication error appears when someone uses a Hotmail, Outlook.com, Live or MSN address with the work or school option of Claude's Microsoft 365 connector. Team and Enterprise plans show no other route for such an account. People on Free, Pro, Max and Ultra plans do have one, and can connect successfully by choosing the personal account option.